**Deactivate**, found in the **…** menu on a user's card on the **Users** page of the Claude government organization admin portal, has three effects on the account. It signs the account out everywhere, it refuses any further sign-in to the account, and it releases the seat that the account held. One thing stays untouched: an admin API key that the user could have seen continues to work until it is revoked, so revoking such keys is a separate job.